Dmitri runs an agent that reads long online articles for a local history society, and he wants to limit how much of each page ends up in the agent's context.

His agent is an `anthropic_beta_agent` resource in the Anthropic Terraform provider. The `web_fetch` entry in `tools.agent_toolset_20260401.configs` has an optional Number attribute, `max_content_tokens`, which sets the maximum number of tokens of fetched text content included in context. The limit counts per `web_fetch` call. Here Dmitri picks a figure of his own:

```terraform
tools = [{
  agent_toolset_20260401 = {
    configs = [{ web_fetch = { max_content_tokens = 8000 } }]
  }
}]
```

One exception matters for his work. `max_content_tokens` does not apply to binary content such as PDFs, so a PDF newsletter that the tool fetches is outside this cap.